HTTP `400` and `404` mean different things on `GET /v1/compliance/transparency_log/inclusion`, the Compliance API endpoint that proves an event is in the Access Transparency log (beta). A `400` points at the request: `leaf_index` is missing or is not a non-negative integer. A `404` points at coverage: the index is well formed, yet the latest published checkpoint (the signed commitment to the log's entries) does not cover that position. Every transparency log endpoint also returns `404` until the log has been created.